# Release note review: asking linked customers for new scopes

**Proposal under review:** our app, which bills Claude API usage through Linked billing (a beta part of Claude Platform OAuth), needs different scopes, meaning a different set of permissions. Existing customers will pass through the approval page again. The reviewer raised four comments on the draft.

**Draft: "Customers will be briefly unlinked."**
Reword this. Approving again with other scopes replaces the old connection with a new one, and the customer stays linked. The original approver needn't still work there either, as a connection belongs to the customer's entire Claude organization and outlasts that person's departure.

**Draft: "Anthropic will email a confirmation."**
Remove it. No email accompanies the replacement, and none is sent when a customer approves again while still linked. The linking email depends on the back end exchanging the code after approval, so an approval whose code is never exchanged sends nothing. Our own interface has to confirm that the customer is linked.

**Draft: "Workers retry token refresh from the queue until it succeeds."**
This is risky. Reusing a refresh token more than 30 seconds after its first use ends the connection, and the customer receives no email. A delayed retry can exceed that window.

**Draft: "QA will prune test accounts and delete the staging app afterward."**
Note the effects. Taking the approving test user off the **Test users** list ends that connection, and deleting an app ends all of its connections at once. Neither action sends an email.